**`ClaudeAgentOptions`: tool, prompt and permission fields (Python Agent SDK)**

`ClaudeAgentOptions` is the configuration dataclass for Claude Code queries in the Python Agent SDK. Each of its fields has a default, so you set only the ones you need. Tools are configured through `tools`, `allowed_tools` and `disallowed_tools`, the prompt through `system_prompt`, and MCP servers through `mcp_servers` and `strict_mcp_config`. Further fields are `permission_mode`, `permission_prompt_tool_name`, `can_use_tool`, `hooks`, `sandbox` and `ask_when_auto_mode_cannot_check`.

```python
options = ClaudeAgentOptions(
    system_prompt="You are an expert Python developer",
    permission_mode="acceptEdits",
)
```